**Check for Updates… before the first bootstrap response**

**Check for Updates…** in Claude Desktop shows a message that begins "Your organization’s settings haven’t loaded yet" while the app is still waiting to apply a response from the organization's bootstrap server, the endpoint that returns per-user configuration. This happens on macOS and Windows where machine-wide device management sets `bootstrapUrl` to the organization's own server. Applying a response takes a sign-in where the server asks for one. If users can't sign in with the version they have, the administrator should distribute a newer version through MDM (mobile device management).